**Why test prompts for a skill should look messy**

People who ask an agent for help may mention a file like `~/Downloads/report_final_v2.xlsx`, explain that "my manager asked me to..." do something, cite a column name, a company or a data value, and write casually with abbreviations and the odd typo. Generic test prompts lack that context. When checking whether an Agent Skill's `description` causes the agent to load the skill, authors therefore build these traits into their trigger eval queries, the labeled prompts that record whether the skill ought to activate.